**Signs that your store lacks an attestation event**

One sign is an `attested_at` from the Security posture endpoint that is more recent than everything you stored for the control, or a present attestation where you stored nothing. Another is `status` `failed` with no `current_value` (`null`) when your newest activity is not `control_failed` or does not exist; this means an attestation as Failed is missing, and you act a single time once `status` moves off `failed`. The Compliance API daily check numbers these rows 10 and 11 and handles both through its placeholder rules.